A self-hosted Claude Managed Agents worker (beta) can learn which work item to handle from `ANTHROPIC_*` environment variables, from arguments, or from a mix, because the fallback applies to each value separately. You might pass `work_secret` directly and let the work, session and environment IDs come from `ANTHROPIC_WORK_ID`, `ANTHROPIC_SESSION_ID` and `ANTHROPIC_ENVIRONMENT_ID`. The full Python argument set is `work_id`, `session_id`, `environment_id`, `work_secret` (TypeScript: `workId`, `sessionId`, `environmentId`, `workSecret`; Go: `WorkID`, `SessionID`, `EnvironmentID`, `WorkSecret`). The method that behaves this way is `handle_item()` on `EnvironmentWorker` (TypeScript: `handleItem()`; Go: `HandleItem()`).